**Where a Managed Agents turn's prompts and replies are recorded**

To read what went into and came out of a Claude Managed Agents turn, open its OpenTelemetry turn span with the Full content mode on; the default mode, Metadata only, omits prompts and responses. What the agent produced (its messages, tool uses, and tool results) is in `gen_ai.output.messages`. What it received (your messages and tool results, `system.message` events, and messages from other threads) is in `gen_ai.input.messages`. For the system prompt, go to the thread's first turn span and read `gen_ai.system_instructions`.